Two kinds of Claude Code subagent can start working again in the background without a fresh `Agent` invocation. The first is a subagent that has completed. The second is one that Claude itself halted using the `TaskStop` tool, once the stopped run has exited. In both cases the trigger is a message that Claude sends with the `SendMessage` tool.